**`/code-review` changes in Claude Code 2.1.329**

`/code-review` in Claude Code changed in two ways in version 2.1.329 (November 19, 2026). Run with no target, it reviewed the whole branch against the default branch on most models. Run as `/code-review <pr number> --fix`, or given a pull request URL, it stopped without reviewing when `gh pr diff` was refused or failed.

```
/code-review
/code-review <pr number> --fix
```